**How far preserved thinking invalidation reaches**

Preserved thinking invalidation runs forward from the point of an edit. On Claude API models that have the feature, such as Claude Mythos 5.1 and Claude Haiku 5.5, each `thinking` block's `signature` covers all messages before it, so a single change to an earlier turn invalidates every block that comes after. The failure also persists: each later request that replays one of those stale blocks fails the check on it again.